**Stdout of a Claude Code hook that returns JSON**

Stdout should hold the JSON object and nothing else when a Claude Code hook uses JSON output, the approach where a hook exits 0 and prints an object for Claude Code to read. For a hook that isn't `async`, any additional text on stdout keeps Claude Code from reading the object as JSON. The extra text need not come from the hook script itself: a line that your shell profile echoes at startup has the same effect and has to be silenced.